**Identifying the model in use from a hook**

Starting with Claude Code v2.1.345, a hook (an automatic handler for a lifecycle event) can tell which model is in use when events like `PreToolUse`, `PostToolUse`, `PermissionRequest`, `Stop` or `SubagentStop` fire. It receives a model ID, for example `"claude-opus-4-6[1m]"` or `"claude-opus-4-8"`. When the hook fires within a subagent, the ID is that of the model the subagent uses. The JSON input delivers this ID in the `model` field.

```json
{
  "hook_event_name": "PreToolUse",
  "model": "claude-opus-4-6[1m]"
}
```